A fundraising coordinator at a wildlife charity remembers that a colleague made a good slide about volunteer numbers last spring, but he can't recall which deck holds it. He would like to find it, use it again, tidy up the team's collection and send the new version to donors.

Building new decks is only part of what the Pitch plugin for Claude does. Its marketplace listing names four further abilities: "Search your decks and reuse their content, organize your workspace, set up share links, and track engagement." Going by that description, he can search his decks for the old slide and reuse its content, and he can organize the workspace. He can then set up a share link for the donors and track engagement once it has gone out.